Workspaces that share one Google Cloud project do not form a trust boundary on Claude Models on Google Cloud (Anthropic managed). A Google Cloud IAM role applies to each workspace in its project, so a role granted for a low-trust Claude Managed Agents (beta) workload also covers the workspace of a high-trust workload next to it. Two workspaces in the same project therefore leave the two workloads unseparated. Each trust level needs a Google Cloud project of its own.